Typical turn length is a misleading guide when sizing an agent's output limit on the Claude API, because one oversized turn is enough to end a whole attempt. In Anthropic's internal repository-task measurements, a 16,384-token limit terminated 85% of Claude Fable 5.2's attempts. Yet almost every turn stayed far below that size, and only 1.7% exceeded it when the model had a higher limit. Covering those rare long turns is the purpose of a larger `max_tokens` value.